**`sessions.events.list` and the `data` attribute**

`client.beta.sessions.events.list` is the Python SDK call that fetches a session's full event history in Claude Managed Agents (beta). You pass the session's ID, and the events are found on the result's `data` attribute. The loop below writes out each event's `type` in brackets, followed by its `processed_at` value:

```python
events = client.beta.sessions.events.list(session.id)
for event in events.data:
    print(f"[{event.type}] {event.processed_at}")
```